No attempt at `low` or `medium` effort was cut short by the token limit in Anthropic's SWE-bench Pro runs of Claude Opus 5.5, Claude Sonnet 5.5 and Claude Fable 5.2. At `high`, the outcome depended on the model: Opus 5.5 and Sonnet 5.5 lost nothing, while Fable 5.2 had 8 of its 463 attempts cut off and recorded as failures. At `xhigh`, Opus 5.5 had 2 attempts cut off. The limit responsible was the 16,384-token cap per turn that these runs shared.